A site reliability engineer supports several subsidiaries and wants a single list of local sessions for all of them. She asks a teammate whether she must loop over each subsidiary separately, and what limits the results.

Anthropic's Compliance API has one endpoint for the whole job:

```
GET /v1/compliance/apps/sessions/local
```

It lists local sessions across the organizations the key may read. The path has no organization placeholder, so she does not name each subsidiary in the URL. The scope comes from the key used for the request: the list spans the organizations that key may read. If a subsidiary's sessions are absent from the results, that condition is the one to check. To retrieve a single local session afterward, she calls `GET /v1/compliance/apps/sessions/local/{local_session_id}`.